Sending `version` with an agent update in Claude Managed Agents (beta) sets a precondition on the request. The field is optional, but a supplied value must be at least 1 and has to equal the agent's current version. A mismatch returns a 409 error. The mismatch alone decides this: the 409 comes back even if every field in the request already equals what is stored. Recovery consists of rereading the agent and retrying the update. C# and Go spell the field `Version`.